Nadia's sprint plan for connecting a gym membership app to Claude lists six tools to write first, such as class lookup and booking, with "figure out sign-in" as the last ticket. She expects to drop in a generic login setup at the end.

For an MCP (Model Context Protocol) server built for Claude, that order should be reversed: decide on authentication before writing tool code. Claude's OAuth client differs from the generic MCP specification in a few places, so a generic setup needs checking against it.

Nadia should move the ticket to the top and pick among OAuth 2.0, a static credential sent as a request header, or no authentication. If she picks OAuth, she checks four parts of her setup against Claude's client: the authorization specification version, client registration, the redirect URI, and token refresh. The booking tools come after that.